**Workspace ID on the params or as a client header: does it matter which I use in the Anthropic Rust SDK?**

Both exist for an API key that isn't scoped to one workspace, and they differ in reach. In the beta Rust SDK for the Claude API, `.workspace_id("wrkspc_...")` on a request's params names the workspace for that request, so you repeat it each time. The header form is set once when the client is built:

```rust
let client = anthropic::ClientBuilder::from_env()
    .default_header("anthropic-workspace-id", id)
    .build()?;
```

The choice matters if you also make Admin API calls, because the Admin API refuses the `anthropic-workspace-id` header. A client built with that default header is the wrong one to use for those calls.